# Design Review: One Claude Prompt Doing Three Analyses

**Submitted design**

A developer proposes a feature that reviews a draft product description. One request to Claude would check the tone, check the clarity and check the completeness of the draft, then give an overall verdict.

**Review comments**

*1. The task fits a parallelization workflow.* In that pattern, a complex task is split into specialized sub-tasks that go to Claude simultaneously, and a final step aggregates the results. It works well when the task breaks down into independent sub-problems, for example when Claude must consider multiple options, run several types of analysis, or handle different aspects of one problem at once. Tone, clarity and completeness are three such aspects, and none of the checks needs the output of another.

*2. Each check deserves its own prompt.* Parallelization is particularly useful where sub-tasks benefit from specialized prompting. What makes a good tone review differs from what makes a good completeness review, and separate requests let each prompt spell out its own criteria.

*3. Coverage is a stated goal.* The feature should examine all three aspects thoroughly. The pattern is also especially useful when thorough coverage is wanted without overwhelming Claude with too much complexity in a single request.

*4. Maintenance would be simpler.* In the submitted design, all the instructions share one prompt. After the split, the prompt for each sub-task can be tested and improved independently, so the clarity check can be refined without editing the other two.

**Recommendation**

Replace the single request with three parallel requests, one per check, each receiving the same draft. Add a fourth request to Claude that takes the three analyses and produces the overall verdict.